**I've been converting all my XML and YAML to JSON before sending it to an agent, because I figured structured data had to be JSON. True?**

That conversion isn't required. Claude Managed Agents (beta) agents work with mounted data files in CSV (`.csv`), JSON (`.json`), XML (`.xml`) and YAML (`.yaml`), and those four are examples drawn from a broader rule that any file type is allowed. Mount each file in its native format through the session's `resources` array, shown in Python:

```python
resources = [
    {"type": "file", "file_id": "file_abc123", "mount_path": "/catalog.xml"},
    {"type": "file", "file_id": "file_def456", "mount_path": "/settings.yaml"},
]
```

The agent reads them at `/mnt/session/uploads/catalog.xml` and `/mnt/session/uploads/settings.yaml`.